**How Claude Tag hands back changes on GitLab and on GitHub**

The GitLab connector in Claude Tag hands work back through the GitLab API: Claude manages issues and comments on merge requests. It cannot push over HTTPS, because the connector's token does not authenticate git. On GitHub, the form of delivery is different, with Claude Tag producing draft pull requests that are authored by the Claude GitHub App.